A piano-tuning service books visits through a Ruby assistant that lets the SDK run its calendar function automatically. The owner prefers to avoid beta features, so the developer considers replacing `claude-opus-5-6` with an older model, `claude-haiku-4-5-20251001`, hoping the label disappears.

The swap would change nothing about the status. The helper in use is the tool runner, which runs tools when Claude calls them and manages conversation state, and it is in beta on every model. Both models support it, as do `claude-sonnet-4-6` and `claude-fable-5-2`, all with the same beta status. The Ruby call remains `client.beta.messages.tool_runner` whichever of them is chosen.

The developer can pick a model for other reasons and keep the tool runner as a beta feature. The other route is the manual loop, in which the application handles tool calls, tool results and conversation management itself.